Three weeks after customers connected their Claude organizations to a slide-deck generator, its developer notices that every request still lands on her own bill. Nothing is broken. In Linked billing, a beta feature of the Claude API, linking alone doesn't move any charges. The request body names the payer, and a body with no `billing_policy` field is paid by the developer.

To charge the linked customer, the body sets `bill_to` to `user_profile`:

```json
{
  "billing_policy": { "bill_to": "user_profile" }
}
```

Setting `bill_to` to `self` charges the developer, the same result as omitting the field. The customer is named in the `anthropic-user-profile-id` header, and a request that carries `billing_policy` needs the beta header `user-profiles-billing-2026-10-01`.

One exception changes the default: if Anthropic has limited her organization to billing customers, she can't pay for requests herself.